Where a cloud account link begins depends partly on what you want from it. Most links follow the standard steps in Anthropic's Verification Portal, but two goals on Amazon Bedrock call for starting in AWS: zero data retention (ZDR) and Enterprise Frontier Safeguards (EFS). A company seeking ZDR for itself asks its account team how to start. One seeking ZDR for its end customers follows the procedure dedicated to that, and EFS likewise has a procedure of its own.